**Auto mode's classifier, deny rules and managed settings in Claude Code**

Auto mode's classifier, deny rules and managed settings all affect what Claude Code can touch, but they are different in kind. The classifier in auto mode, the mode that lets commands run without individual approval, is non-deterministic: it sits on the side where Claude decides. Deny rules and managed settings are deterministic: the user configures them and Claude Code, the harness, applies them.